**Q: The sample config for the Claude apps gateway is built around Okta. One of our teams uses Google and another uses Entra app roles. What changes for them?**

Each of those identity providers has a specific setting in the `oidc` section of `gateway.yaml`, the section that tells the Claude apps gateway how developers sign in.

For Google, add extra authorization parameters:

```yaml
oidc:
  extra_auth_params: { access_type: offline, prompt: consent }
```

For Entra app roles, point `groups_claim` at `roles` instead of `groups`:

```yaml
oidc:
  groups_claim: roles
```

These fragments sit alongside your own `issuer`, `client_id` and `client_secret`. If you are unsure which claim names arrive, start the gateway with `CLAUDE_GATEWAY_LOG_LEVEL=debug`, which logs the claim names in each id_token.